**Replacing a timer that checks for jobs**

An event-catering company uses an agent to build shopping lists whenever a booking is confirmed, which happens in irregular bursts. Its developer wrote a timer that starts a process every few minutes, looks for work and usually finds none.

Claude Managed Agents (beta, header `managed-agents-2026-04-01`) has a webhook-triggered pattern for self-hosted workers that replaces the timer. A handler wakes when the `session.status_run_started` event fires and then begins polling the queue, so no poller sits idle between bookings.

There is a condition: Anthropic must be able to reach the webhook endpoint that receives the event. The company already hosts a public web service, so it defines an endpoint in the Claude Console that listens for `session.status_run_started`. The handler must use an SDK worker in Python, TypeScript or Go, because the `ant` CLI worker can't be triggered by webhooks.